The `onboarding` skill of Claude for Manufacturing has a guardrail for rates found in uploaded files, which follow Step 10. Claude is told to place such a rate in the approval draft's internal rates section, shown once with the file name as its source, for example "labor rate 71.00/hr, from Q-2026-0412 quote.xlsx". It is written as confirmed only on a yes, with the name of the person who said yes. The rate is never restated anywhere else, so the setup summary's line for that file reads "supplied commercial rates (see the approval draft)".